Trailing newlines in tool call string parameters are preserved by Claude 4.5 and later models, a group that includes Claude Haiku 5.5. A tool call string parameter is a string value that the model passes when it calls a tool. Messages API code migrated from Claude Haiku 3.5 or Claude Haiku 3 that matches those strings exactly has to allow for the newline. These two values, for example, are not equal:

```text
"done"
"done\n"
```